**Q: Our history trimmer drops assistant messages that aren't a final answer. Would that hurt when a Claude API turn with server-side tools pauses more than once?**

Yes, it can produce a 400 error. A turn that uses server-side tools like web search or code execution can return `stop_reason: "pause_turn"` several times, and those responses depend on each other. A later response can open with the result of a tool call that was issued in an earlier one. If your trimmer has removed the message containing that call, the API rejects the request with a 400.

Exempt paused responses from trimming. Append each one to `messages` as its own new assistant message, unchanged, and keep all of them, not only the newest, when you send the next request.